Hook configuration and MCP server configuration can live in their own files, with a Claude Code plugin's manifest pointing to them by path. The enterprise-devops sample in the advanced example of plugin-dev's plugin-structure skill, in Anthropic's anthropics/claude-plugins-official repository, does this with `"hooks": "./hooks/hooks.json"` and `"mcpServers": "./.mcp.json"`, both plain strings. Every component path in that sample `plugin.json` is written as a relative path starting with `./`.